**Watching only the SSO control**

*All my monitor cares about is `sso_enabled`. Surely I can append it to the Security posture path, REST-style, and skip the rest? And if I can't, how many pages must I walk to find it?*

Neither step applies. The Compliance API Security posture endpoint has no subresources, so there's no path for a single control and none for a summary. The response also isn't paginated: one call returns the whole `controls` array, which is never empty. Pick your entry out locally. In Python, with the parsed JSON body in `posture`:

```python
sso = next(
    (c for c in posture["controls"] if c["id"] == "sso_enabled"),
    None,
)
```

Filtering through the URL's query string won't work either, since any query parameter returns 400.